**Q: I'm using the old Command Prompt on Windows, not PowerShell. Am I stuck with whatever Claude Code version is newest?**

No. Windows CMD can install either the stable channel or an exact version with Claude Code's native installer. The command downloads `install.cmd`, runs it, and deletes it, and your argument goes right after the `install.cmd` that runs.

Stable channel, a version typically about one week old that skips releases with major regressions:

```batch
curl -fsSL https://claude.ai/install.cmd -o install.cmd && install.cmd stable && del install.cmd
```

A specific version, such as 2.1.89:

```batch
curl -fsSL https://claude.ai/install.cmd -o install.cmd && install.cmd 2.1.89 && del install.cmd
```

A channel selected at install time becomes the default for auto-updates.